Seeing `pending`, `running` or `evaluating` for an outcome in Claude Managed Agents (beta) means its evaluation against the rubric has not completed yet. A client can wait for `span.outcome_evaluation_end` on the event stream, or it can ask again later. Asking again in the Python SDK looks like this, where `session` was created earlier:

```python
session = client.beta.sessions.retrieve(session.id)
for outcome in session.outcome_evaluations:
    print(outcome.outcome_id, outcome.result)
```

Over HTTP, the same check is a poll of `GET /v1/sessions/{session_id}`, and the field to read is `outcome_evaluations[].result`.